Holding a Business Associate Agreement (BAA) with a cloud provider doesn't permit a company to send protected health information (PHI) through Enterprise Frontier Safeguards (EFS) on Google Cloud. Traffic containing PHI stays out of EFS regardless of that agreement. A BAA signed with Anthropic has a different effect: the company's organization can't currently get EFS on Claude models on Google Cloud (Google managed). Both rules apply to platforms that want to offer the EFS beta to their own end customers.